A platform engineer inherits a monitoring setup from a colleague who moved teams. She knows that traces from the company's Claude API usage are supposed to flow into their observability tool, but she doesn't know how the export is configured or whether it has worked lately.

The Claude API answers this with Retrieve a Telemetry Destination, an endpoint in the beta organization part of the API. A telemetry destination is the OTLP/HTTP endpoint to which the API delivers OpenTelemetry spans. One request reads three things about a single destination: its configuration, its state, and its most recent delivery results.

```
GET /v1/organizations/telemetry_destinations/{destination_id}
```

She replaces `{destination_id}` with the destination's ID, which begins with `tdst_`. The response then shows her where spans are sent, whether the destination is enabled, and when a delivery last succeeded or failed.